A person about to hand over a plant's labor or burden rate should know where that number will end up before giving it. For that reason, Anthropic's Claude for Manufacturing plugin explains the destination ahead of the questions: the values go on the plant's private rates page in their Claude account and never appear on the setup page a teammate might be shown. Only after saying so does it ask for the rates, one by one and in plain language. This happens in step 10 of the plugin's `onboarding` skill.